A product manager at a property-rental firm looks over a finished MCP server and sees one tool for each address in the firm's web API, each named after that address. Doing anything useful takes a long chain of calls. She wants to know whether this design counts as done.

The quality checklist in the Python guide of Anthropic's mcp-builder skill, meant to be checked before an implementation is finalized, speaks to this under Strategic Design. One item reads "Tools enable complete workflows, not just API endpoint wrappers". The next reads "Tool names reflect natural task subdivisions".

Her team would therefore review the tools against the workflows that agents need to complete, and name each tool for a natural part of the task. Elsewhere the guide asks for clear, action-oriented snake_case names that include the service, such as `github_create_issue` and `slack_send_message`.